With no service name after it, `docker compose up --build -d` brings up the remainder of a self-hosted Claude Managed Agents stack, sandboxes included, near the end of a database restore on Docker Compose.

```bash
docker compose up --build -d
```

Restart any workers you stopped before running it. Use your first terminal, since the second one is pointed at the server as a client and `docker compose` there would pass the client's variables to the server. Running it permanently deletes the `/workspace` files of sessions created since the backup, even with idle cleanup off.